**Claude Code in CI or the Agent SDK for a monitoring agent**

A team whose monitoring agent is a service that receives webhooks can build it on the Agent SDK, while a team working in CI can run Claude Code non-interactively. Either choice also needs read access to the repository and a queryable place where metrics are kept. Prometheus, the CI system's API and equivalents all serve as that metrics store for the detection script. Together these make up the infrastructure that Claude Academy's AI-native SDLC playbook lists for the monitoring loop in Stage 6: Maintain.